**Pairing session: "Why can't I see the researcher typing?" (Claude Managed Agents)**

Two developers are looking at a multiagent Claude Managed Agents (beta) session in which the primary thread delegates work to a researcher subagent. Live previews, the events that show assistant text while it is being generated, are enabled on the session stream.

**Mira:** The primary agent's text streams in nicely, but the researcher's never does.

**Tomás:** Which endpoint are you reading?

**Mira:** `GET /v1/sessions/{id}/events/stream`.

**Tomás:** Previews on that one are limited to the primary thread. A child thread's previews are never cross-posted to it. Open `GET /v1/sessions/{sid}/threads/{tid}/stream` for the researcher and put `event_deltas[]` on that request too. Both endpoints take it.

**Mira:** Then I feed both streams into my accumulator, the object that collects the fragments?

**Tomás:** Create a second instance. A connection previews just the thread it reads, so it is one accumulator per connection.

**Mira:** Could I also preview `agent.thread_message_sent`, to watch the handoff being written?

**Tomás:** That gets a 400. The accepted values are `agent.message` and `agent.thinking`. You also get a 400 for sending more than 100 values.

**Mira:** I'll add `agent.thinking` and print the researcher's reasoning next to its answer.

**Tomás:** There is no reasoning to print. For thinking you receive an `event_start` and no `event_delta` events after it, and the buffered `agent.thinking` that concludes the preview has no thinking content either. It works as a progress signal.

**Mira:** So a "thinking" indicator is all it supports, and the text comes from `agent.message`.

**Tomás:** Right, that is the only type with deltas.